**Plugin connector sign-in and plugin confirmation**

Sign-in for a plugin's own connector was added to Cowork and Chat in Claude Desktop v4.23118.0 (2026-11-05), for third-party deployments. A single sign-in served all of the person's tasks, chats and scheduled tasks. The release also added a confirmation that appeared before a person added, uploaded or turned on a plugin that the organization didn't provide.